**Q: On Windows, I pasted my folder path straight into the Claude for Desktop config for my Go MCP server, single backslashes and all. That should be fine, right?**

It needs two adjustments. In `claude_desktop_config.json`, a Windows path must use double backslashes (`\\`) or forward slashes (`/`), and the path to a compiled Go Model Context Protocol (MCP) server must include the `.exe` extension:

```json
{
  "mcpServers": {
    "weather": {
      "command": "C:\\ABSOLUTE\\PATH\\TO\\PARENT\\FOLDER\\weather\\weather.exe"
    }
  }
}
```

The path must also be absolute. Running `cd` in Windows Command Prompt from your project directory shows the folder's full path. The configuration file is at `$env:AppData\Claude\claude_desktop_config.json`. Once you have corrected the path, save the file and restart Claude for Desktop.